A support-tools engineer is chasing odd replies in her product. Her collector receives spans, but none of them show what was asked or what came back.

She created her OpenTelemetry destination with the `anthropic_beta_telemetry_destination` resource of the Anthropic Terraform provider, which is in public beta. Its `traces.content_mode` argument sets what the exported spans contain, and it accepts two values, `"metadata_only"` and `"content"`. On create it defaults to `metadata_only`, so she got no prompts or responses. Choosing `content` adds model prompts, responses, and tool inputs and outputs:

```terraform
resource "anthropic_beta_telemetry_destination" "example_beta_telemetry_destination" {
  endpoint_url = "https://gateway.example.com"
  workspaces   = { all = {} }
  traces       = { content_mode = "content" }
}
```

On update, `null` sets `metadata_only`. Removing the argument from the Terraform configuration is different, because the destination then keeps its current value.